When regenerating an artifact from an unchanged prompt swings a Claude-powered app's eval score by more than one edit could plausibly move it, single-build comparisons stop being informative. Rerunning the eval more often against that one artifact leaves the build-to-build variation invisible. Two options remain for the hill-climb. You can tune something that sits nearer to the score, or you can generate the artifact several times for every variant and average the scores over those builds, which gives what are called build-pooled means.